A university lab keeps its own Kubernetes cluster for agents that analyze simulation output. It isn't on any cloud provider, and the admin is unsure whether the nodes can support an isolated container runtime.

For such a cluster, self-hosted Claude Managed Agents uses `platform` set to `generic` in `cma-values.yaml`. It needs a RuntimeClass for gVisor or another sandboxed runtime, and that class's name goes in `runtimeClass.name`. If the lab's class is called `gvisor`:

```yaml
platform: generic
runtimeClass:
  name: gvisor
```

The upstream Agent Sandbox controller with its extensions and a network plugin that enforces NetworkPolicy are required too.

There is a fallback when the nodes of an Amazon EKS, AKS or generic cluster can't run gVisor or Kata: sandboxes can run under `runc`. They then share their node's kernel, which isolates them less.